**Matching a tool's output to the call that requested it in MCP sampling**

After running `get_weather` for Paris, an MCP server has to link the output to the LLM's request, a `tool_use` block with the id `call_abc123`. It copies that id into `toolUseId`, wraps the output in a `content` array, and sends the resulting `tool_result` block in a user-role message of the next `sampling/createMessage` request:

```json
{"role": "user", "content": [
  {"type": "tool_result", "toolUseId": "call_abc123", "content": [{"type": "text", "text": "Weather in Paris: 18°C, partly cloudy"}]}
]}
```

Text, image or audio content may not be mixed in beside the results. Tool-enabled requests need `sampling.tools`, and new implementations SHOULD NOT adopt sampling, deprecated in protocol version `2026-07-28`.